A change in your content's retention state is reported to you no matter who caused it. On the uncommon occasions when Anthropic holds particular content past the usual retention period, such as severely harmful material required for a continuing investigation, the action leaves a customer-visible log entry. The initiator may be an automated safety pipeline, although preservation typically follows a person's review. Claude Platform's Access Transparency writes that entry to the Compliance API Activity Feed under the type `cmek_preserve`.